**Q: Am I right that the Page 1 metrics table in the initiating-coverage template shows three years of actuals and two years of estimates?**

You are. The report template of the initiating-coverage skill, in the equity-research plugin of Anthropic's anthropics/financial-services repository, gives the financial and valuation metrics table five year columns:

```
[Year-3]A   [Year-2]A   [Year-1]A   [Year]E    [Year+1]E
```

The first three columns are historical years, and the last two are projections for the current year and the next one. A note under the table explains the letters: use the "A" suffix for actual/historical years and the "E" suffix for estimated/projected years. The table closes with the line "Source: Company data, [Firm Name] estimates."